**If my panorama is too wide for the model, does Claude crop it or squash it into a square?**

By default it does neither: the Claude API scales the image down with its aspect ratio preserved. Every Claude model has a long-edge limit and a limit on visual tokens (28×28-pixel patches). An image over either one is shrunk to the largest size that fits the model's resolution tier, and that puts a ceiling on its token cost.

There are two departures from the default. You can set the `transformations` field on the image block so that an oversized image returns an error. And oversized screenshots or zoom images returned to the computer use and browser use toolsets are always rejected with a validation error, never shrunk.